A university lab's system administrator, Tomasz, maintains a shared server where researchers run transcript-analysis scripts that call Claude. The server still has Python 3.9, and a researcher asks him to move the Anthropic Python SDK from `0.x` to version 1. He wants to know how much of the environment he has to rebuild.

The interpreter must come first. Version 1 of the SDK raised the minimum supported Python version from 3.9 to 3.10, so the scripts need Python 3.10 or later. Nothing else about the environment has to change. Pydantic v1 and v2 both remain supported, so the lab can keep whichever one it uses.

Once Python 3.10 or newer is in place, Tomasz installs v1:

```sh
pip install --upgrade "anthropic>=1,<2"
```

Running a type checker such as `pyright` or `mypy` afterwards flags almost all of the code changes that v1 requires.